Reviewing plans for a used-car search agent built on `claude-opus-5-6`, a team lead asks whether any defense against hostile listings comes built in, and whether the team could then skip its own safeguards.

There is one. Anthropic has trained the model to resist prompt injections, which are instructions planted in page content, and adds another layer for the browser use tool (`browser_toolset_20260801`). Classifiers automatically scan what the browser returns, such as page text or screenshots. When they flag a potential injection, they steer the model to check whether the instruction really came from you before acting on it.

The safeguards still belong in the plan. Even with the classifiers in place, it remains important to isolate the browser in a dedicated container or virtual machine, enforce a domain allowlist, refuse URL schemes other than `http` or `https`, and have a human confirm consequential actions.